**What `/code-review` and `/code-review ultra` can target**

`/code-review` in Claude Code accepts four kinds of target: your working diff, a pull request, a branch, or a path. `/code-review ultra`, which launches the research preview cloud review called ultrareview, has a narrower list and targets either your working diff or a pull request. Run in a git repository with no argument, `/code-review ultra` reviews the diff between your current branch and the default branch, including uncommitted and staged changes.